An esports league has a TypeScript admin panel, a C# match server, Ruby scripts and shell jobs, and each may need to uncap a recap-writing agent on finals day. A developer wants the exact spelling for every stack.

In Claude Managed Agents (beta), a session update removes the session budget by sending an explicit null:

- TypeScript: `budget: null`
- C#: `Budget = null`
- Ruby: `budget: nil`
- CLI: `--budget null`
- JSON: `"budget": null`
- Java: `.budget(Optional.empty())`
- Rust: `.budget(Nullable::Null)`
- Go: `Budget: param.NullStruct[anthropic.BetaManagedAgentsBudgetLimitParam]()`
- PHP: `requestOptions: ['extraBodyParams' => ['budget' => null]]`

Every form has the same effect. The cap disappears, the work that it paused resumes, and the step cannot be undone, because a session whose budget was removed cannot get a new one. A service that needs a ceiling to stay in place should change `max_list_cost` instead.